Within a day, a financial services company had begun testing and deploying Claude in Amazon Bedrock, by its CTO's account. Claude fit into the company's existing Amazon Web Services (AWS) infrastructure, and the fast start let the team quickly iterate on and refine its AI Risk Agents, which automate risk work for banks and fintechs. Anthropic's case study identifies the company as Inscribe and the CTO as Conor Burke.